**Q: I'm passing five tool definitions to Claude. Do I have to mark every one of them to get them cached?**

No, one marker is enough. To cache tool schemas in a Claude API request, add a cache control field to the last tool in your tools list. The field looks like this:

```python
"cache_control": {"type": "ephemeral"}
```

With five tools, it goes on the fifth. The first request then writes to the prompt cache, and later requests with identical tools read from it.

Two cautions apply. A cache breakpoint, meaning the place where you put `cache_control`, writes nothing if the content up to that point is under the minimum length. Also, changing even a single character in the tools invalidates the whole cache for the tools.